**Q: With thinking type 'between_tools' in the Claude API, thinking is actually off even though I can still get thinking blocks back. Do I have that right?**

Yes. In the Claude API, the thinking type 'between_tools' turns thinking off. If the model writes any short progress updates between its tool calls, those updates come back as thinking blocks. Under this setting, a thinking block of that kind holds a progress note written between tool calls, with thinking still turned off.

The value is sent as the request's `thinking.type`. To learn whether a given model accepts it, check the `between_tools` key of the `ThinkingTypes` object in the Claude Models API.